Elena is the IT administrator at a law-publishing company. Colleagues have asked her to make Claude available inside the company's Slack, and her finance director wants to know how costs will be bounded before approving anything.

The product involved is Claude Tag, which Anthropic put into beta on June 23, 2026, for Team and Enterprise customers. Setup is an admin's job and has three parts. First, the admin pairs Claude Tag with a Slack workspace. Second, the admin grants it access to tools. Third, the admin sets a monthly spend limit, which gives Elena a concrete figure to bring to the finance director. Once Claude has access to a channel, anyone in that channel can tag @Claude and delegate a task.